The quote-build skill in Anthropic's Claude for Manufacturing plugin assembles two delimited documents in Step 8. One is the customer-facing quote in the plant's template, and the other is the internal cost-basis sheet that the estimator keeps and defends.

```
=== CUSTOMER QUOTE — SENDABLE ===
…the quote, and only the quote…
=== END ===
```

The internal sheet opens with `=== INTERNAL COST SHEET — NOT FOR CUSTOMER ===` and closes with `=== END ===`. Notes to the estimator that belong to neither document go outside both blocks. Narrative cost prose with no delimiter does not count as a cost sheet.